The finance channel has had Claude querying BigQuery for a month, and now the operations channel wants the same. Dev, the admin, tries to reuse the existing credential on the connector's page and gets this message: "This credential was added for one place only".

In Claude Tag, when **Assign access** (the list of places where Claude can use a connector) refuses a credential with that message, the credential stays where it is. To use the service in another place, Dev connects it again at that place.

He goes to **Organization settings > Claude Tag**, selects the **Channels** tab under **Claude's access**, and opens the operations channel's page. There he clicks **Add** under **Claude's access**, selects **Connector**, picks the service under **Connect new**, clicks **Continue**, enters a credential and clicks **Connect**. The finance channel's credential remains in its original place.